During a streamed reply in a cycling-tour planner, the first model produced some thinking and a paragraph of prose, then refused. A backup finished the itinerary, and the developer wants to know how much of the earlier material it had seen.

Server-side fallback on Claude Platform (beta, header `server-side-fallback-2026-07-01`) handles a refusal partway through a stream in a fixed order. `message_start` has named the requested model, the open block closes, a `fallback` block marks the handover, and the fallback model continues.

It continues from the first model's `text` blocks only. The paragraph was read; the thinking wasn't. Such other blocks remain in `content`, but the fallback model doesn't read them.

Two caveats matter. A request that enables Resumable Messages follows different rules for which blocks stay. A request with a schema might get no fallback at this point at all.